An employee who connects a work email account to Claude might wonder whether Claude can now read the CEO's messages. It cannot: Claude reaches only the employee's own inbox. The same boundary holds for other connected services, because Claude's reach is limited to data available to the person who made the connection. This limit is part of how Claude's connectors handle security and permissions.